**Where should the browser run when Claude operates it?**

An agent that lets Claude navigate and interact with webpages should drive a browser with as few privileges as possible. Leave credentials out of its environment, begin with a fresh profile, and give it no filesystem in common with Claude's other tools. From the host, mount nothing except configured upload and download directories. Use a non-root account, and make the root filesystem read-only if the browser permits. All of this belongs in a dedicated container or VM for each session, which is how you isolate the browser host for the browser toolset (beta) in the Python and TypeScript Claude SDKs.